A support engineer, Mateo, gets two tickets about the same Windows app that joins Zoom meetings. One office sees sign-in fail with the number 4, and another sees 16. A new token hasn't helped either.

Neither code is about the token. In the Zoom plugin's list of Zoom Meeting SDK authentication codes for Windows, kept in Anthropic's knowledge-work-plugins repository, code 4 is `AUTHRET_NETWORKISSUE`. It signals a network connection problem, so the listed solution is to check the firewall, proxy settings and internet connection. Code 16 is `AUTHRET_CLIENT_INCOMPATIBLE`, meaning the SDK version is incompatible with the Zoom service, and its solution is to update the SDK to the latest version. Mateo asks the first office about its firewall and proxy, and flags the second ticket for an SDK update.